**Q: What counts as "overdue" on the Claude for Manufacturing Quality Register? We have rows where nobody entered a deadline.**

A row is overdue when two things are true together: its due date is before today, and the row is not closed. A closed NCR (nonconformance write-up) is therefore never overdue, and neither is an open one that is due today.

Rows without a deadline get their own label. The Claude for Manufacturing rules say that a row with no due date reads "no due date", and it counts as neither overdue nor on time. Those rows are not part of the overdue figure in the register's header counts, and they should not be read as on schedule either.